Connecting its own Amazon S3 bucket is the step after which a customer's prompts and responses remain inside the AWS boundary, held in storage under that customer's control. The customer's own team receives the findings, and Anthropic states that the customer's data is retained by neither AWS nor Anthropic. This is how misuse detection works on Amazon Bedrock, where AWS operates Enterprise Frontier Safeguards (EFS).